Repeated 401 errors on requests to the Anthropic API from a Claude Code self-hosted environment can come from bundle configuration. If sessions go through the self-hosted Agent Proxy, a public beta proxy in your own network, look at the Claude Tag bundles (named sets of access) and review their allowed domains and credentials. An entry for `api.anthropic.com` can cause these failures, and so can a wildcard that covers it, such as `*.anthropic.com`. Neither should appear there.